**Q: Our team lives in chat more than email. Can the business-pulse skill in Anthropic's Small Business plugin pick up urgent things there? We use RingEx, so would it also see our calls?**

Chat yes, calls no. The skill's Internal Signals section searches Slack, if connected, for two things: urgent threads with @mentions or urgency signals in channels relevant to the owner, and action items, meaning messages directed at the owner or tagged for follow-up. RingEx Chat, if connected, plays the same role through the `read_team_chat` tool, looking for escalation keywords and threads that need the owner. That RingEx connection is chat only, and no call data exists in it, so your phone calls won't feed the report.